A multi-turn Python chat that uploads only new messages after its first turn can use message threads (beta) on the Claude Messages API. Nothing reaches the API until the first `send`, which creates the thread, and each following `send` continues it and returns an ordinary reply with `content` blocks. The object comes from `client.beta.messages.thread`, available in `anthropic` 2.2.0 and later.

```python
import anthropic

client = anthropic.Anthropic()
chat = client.beta.messages.thread(
    model="claude-opus-5-6", max_tokens=16000, system="You are a cooking tutor."
)  # no request yet
chat.send({"role": "user", "content": "I want to bake bread."})  # creates
answer = chat.send({"role": "user", "content": "Which flour should I buy?"})  # continues
print("".join(b.text for b in answer.content if b.type == "text"))
```